Someone replacing the Claude Sonnet 4 string `claude-sonnet-4-20250514` in Messages API code might look for the eight digits to append for the newer model. There are none to find. Claude Sonnet 5.6 has a single fixed identifier without a date and without an alias as a second name, so the whole replacement value on the Claude API is `claude-sonnet-5-6`.